**Semantic layer versus raw SQL in Anthropic's warehouse skill**

The warehouse skill skeleton printed in Anthropic's June 3, 2026 article "How Anthropic enables self-service data analytics with Claude" gives Claude two routes to an answer and ranks them strictly.

| | Governed semantic layer | Raw SQL |
|---|---|---|
| Status | Required first step and mandatory default for every data question | Fallback |
| What it offers | Same numbers as the BI tool, with joins, grain and filters baked in | Queries written from the reference docs in `references/*.md` |
| When it is used | Always tried first | Only when discovery finds no relevant metric or compilation fails |
| Population filters | Segments, the named canonical filters, which must always be checked | Hand-rolled `WHERE` clauses for those populations, called the dominant wrong-answer mode |

On the semantic route, Claude loads the layer, searches measures and dimensions by keyword, then builds a spec, compiles it to SQL and executes it. Falling back is the fourth step of that same workflow, so raw SQL comes only once the semantic-layer path has been shown not to cover the ask.

To guard that ordering, the skeleton includes a block headed "Don't bail early", which rebuts in advance the excuses agents use to skip the semantic layer. Two are spelled out. A request involving custom date filtering or cohorts is not grounds for raw SQL, because time-dimension specs cover it. A request that "needs a join" is not grounds either, since the metric layer already encapsulates its joins. A placeholder marks three or four further pre-rebutted excuses in the real file.